**Deals tag, Zoom Revenue Accelerator API**

The Deals tag, a group of operations in the Zoom Revenue Accelerator API, contains 8 operations that split evenly. Four are current and use `/zra/deals` paths. The other four match them on `/iq/deals` paths and are marked Deprecated: `listDealsDeprecated`, `getDealInfoDeprecated`, `DeleteActivityFromTheDealDeprecated` and `getDealActivitiesDeprecated`. This breakdown comes from the Revenue Accelerator endpoint inventory in the partner-built Zoom plugin of anthropics/knowledge-work-plugins, which mirrors Zoom's official OpenAPI document.